# Reference card: organization webhook requests, one at a time

Each entry describes an Admin API request for organization webhook endpoints (Claude API, beta, `anthropic-beta: webhooks-2026-10-07`), the URLs where Anthropic sends events about your organization. The encryption notes apply when the default workspace's customer-managed encryption key is in effect. The errors listed are those tied to the request's content or timing.

## Create: `POST /v1/organizations/webhooks`

- **Encryption:** your key encrypts the new endpoint's `name`, `description`, and signing secret.
- **`400`:** the `url` breaks the endpoint field rules, or `enabled_events` names no event types. The message says what's wrong in both cases.
- **`400`:** `enabled_events` contains a type that organization webhook endpoints don't accept. This message lists the accepted types.
- **`409`:** another enabled organization webhook endpoint already has the URL.

## Update: `POST /v1/organizations/webhooks/{webhook_endpoint_id}`

- **Encryption:** any update encrypts `name` and `description`, even one that changes only `state`.
- **`400`:** an invalid `url` or an unaccepted event type. An empty `enabled_events` list leaves the existing types in place.
- **`409`:** the change would leave two enabled endpoints on one URL.

## Replace secret: `POST /v1/organizations/webhooks/{webhook_endpoint_id}/regenerate_signing_secret`

- **Encryption:** your key encrypts the signing secret.

## Any request that names an endpoint

Get, update, delete, and replace-secret requests carry a `webhook_endpoint_id`. When the ID matches no endpoint in your organization, the response is a `404`.

## Concurrent changes

A `409` has a second cause unrelated to URLs: another request changed your organization's endpoints at the same moment. Send the request again in that case. A URL clash needs a different URL or a change to the other endpoint.